**Two engineers, one Claude eval task: a side-by-side comparison**

In this illustrative case, Priya and Tom were each asked to build an eval (inputs, a runner and a grader) for a Claude-powered meeting-notes feature. Their choices differed at four points.

**Fitting the repository.** Tom told the team to adopt an eval framework and convert its samples to a new schema. Priya read how the code was organized and added a script in the same style. Priya's approach is correct: the eval adapts to the codebase, and no framework, restructuring or input schema is required.

**Starting paid calls.** While the rubric was still being debated, Tom ran a few cases and mentioned it afterward. Priya closed the design questions and waited for an explicit OK from the feature's owner. An unapproved run, however small, loses trust faster than it spends tokens.

**Choosing graders.** Tom assigned every criterion to a model judge, an LLM scoring against a rubric, and locked the rubric unseen. Priya used a programmatic check where one existed, such as confirming that an action-items list was present, and showed the owner graded examples before finalizing the rest. Model judges are usually reasonable, but they can be gamed and can latch onto surface features.

**Sharing numbers.** Tom pasted the headline score into chat as soon as the run ended. Priya first confirmed that each metric on each row was present and plausible. That check covers a chat message just as it covers `metrics.md` and `report.html`.